**Warp calls its software factories "self-improving." What in the product is supposed to do the improving?**

Warp's Claude Marketplace listing points to three built-in components: scorers, observability and self-improvement agents. Under the heading "Continuously improve," it says teams can use them "to improve your factory with every run." The factory here is Warp's term for a set of specialized agents orchestrated to automate engineering workflows, from issue triage and implementation through code review and verification. The claim, which is Warp's listing's own, is that improvement is tied to each run of the factory and that the scorers, observability and self-improvement agents ship as part of the platform.